**Questions scientists ask about working with AI**

The answers below come from AI Fluency for Scientists (beta), a Claude Academy course for life scientists.

*What should I do before I give an AI any of my work?*
Make a plan first. It should cover how you will collaborate with the AI and which data you feel comfortable sharing with it. The opening part of the course ends with your own rules for what you want to share.

*Can an AI help with sensitive data that I do not share?*
Getting help with the analysis of sensitive data without sharing the data is one of the three abilities that the course teaches.

*How do I get answers that I can verify?*
Ask for them in a checkable form. The course teaches you to request answers with the code, the assumptions and the sources shown.

*Can I delegate more than a single question?*
The third ability is handing off a whole workflow and then testing whether you can trust what comes back.

*A new model has strong public scores. Is it better for me?*
Those scores say little about your own work, and new models come out often. The course has you build your own benchmark, a repeatable way to measure whether AI is improving at the tasks you care about. With it you can tell in minutes whether a new model does your work better. You also decide ahead of time what you will do when that happens.